**Decision guide: picking an effort level for Claude Sonnet 5.5**

Extended thinking lets Claude reason step by step before it gives its final answer. On Claude Sonnet 5.5 this thinking is adaptive, meaning the model decides how much to think for each request. The model has no `budget_tokens` setting for capping that reasoning. The control in the Claude API is effort, set in the Python SDK as `output_config={"effort": ...}`, and it exchanges depth of thinking for latency and cost.

| Situation | Effort |
|---|---|
| First attempt, or no strong reason to change | `"high"` (the default) |
| Speed and cost outweigh depth | `"medium"` or `"low"` |
| The hardest problems | `"xhigh"` or `"max"` |

Before moving down, know that Claude Sonnet 5.5 at the lower levels may judge that a problem needs no thinking, and the response then carries no `thinking` block. The Claude Cookbook's extended thinking notebook shows this with a puzzle about scheduling five talks into five slots. Requests at `"low"` and `"medium"` came back with a thinking summary of 0 characters. The same prompt produced 423 characters at `"high"` and 813 at `"xhigh"`. An application that displays Claude's reasoning should be ready for a response that has none.

Before moving up, check your limits. Tokens spent on thinking count against `max_tokens`, take up room in the context window, and apply to your rate limits. Give `max_tokens` plenty of headroom so that thinking and the answer both fit, and switch to streaming when the value is very large.